**Where Anthropic's asana plugin lists Asana's endpoints**

To look up an Asana endpoint for audit log events, the Batch API, webhooks, teams and portfolios, custom fields, attachments or tags, the asana plugin from Anthropic supplies one file. That same file also handles subtasks and dependencies, stories (comments and activity), task search, tasks, projects and sections, and users and workspaces. It belongs to the asana-api skill in the anthropics/claude-tag-plugins repository on GitHub and is named `references/api.md`, titled "Asana REST API — Endpoint Reference".